# Side by side: 401, 402 and 403 on three ways of reaching Claude

Teams that call Claude through more than one platform meet the same three access statuses with different places to look. A 401 `authentication_error` concerns the credential, a 402 `billing_error` concerns billing or payment information, and a 403 `permission_error` means the API key lacks permission for the resource it asked for.

| Platform | Status | What to examine |
| --- | --- | --- |
| Claude API | 401 | The credential, such as an API key that is malformed, revoked or expired |
| Claude API | 402 | Payment details in the Claude Console (https://platform.claude.com) |
| Claude API | 403 | Organization access and workspace settings in the Claude Console |
| Claude Platform on AWS | 401 | Also the AWS credentials and the SigV4 request signature |
| Claude Platform on AWS | 402 | Payment details in AWS Marketplace |
| Claude Models on Google Cloud (Anthropic managed) | 401 | Possibly the Google Cloud credentials |
| Claude Models on Google Cloud (Anthropic managed) | 403 | Whether `claude.googleapis.com` is enabled on the project, and whether the caller's IAM role allows the request |

The Google Cloud rows follow from the path a request takes. On Claude Models on Google Cloud (Anthropic managed), Google Cloud checks each request first and only then forwards it to Anthropic, which is why project configuration and IAM roles matter for a 403.

The AWS rows change two habits. An engineer investigating a 401 on Claude Platform on AWS should consider how the request was signed as well as which credential was used, and whoever handles a 402 there opens AWS Marketplace for the payment details.